**Troubleshooting: a Claude Fable 5 stream was blocked partway through**

A mid-stream block means a safety classifier stopped a Claude Fable 5 request after output tokens had started flowing.

**Symptom: the final message has an unexpected block in the middle.** With server-side fallback (beta `server-side-fallback-2026-06-01`, on the native Claude API or Claude Platform on AWS) this is normal. Streamed text is never thrown away, so the final message is the partial output, then a `{"type": "fallback"}` content block, then the fallback model's continuation. Join the text blocks to get the full answer. In the Python SDK:

```python
with client.beta.messages.stream(
    model="claude-fable-5",
    max_tokens=1024,
    messages=messages,
    betas=["server-side-fallback-2026-06-01"],
    fallbacks=[{"model": "claude-opus-4-8"}],
) as stream:
    final = stream.get_final_message()

text = "".join(b.text for b in final.content if b.type == "text")
```

**Symptom: `final.stop_reason` is `"refusal"` despite the fallback list.** Every model in the chain refused the turn.

**Symptom: the block was charged although its category is not billed for blocks before output.** The category exemptions cover only blocks that happen before any output. After streaming has begun, the input tokens and the output already delivered are billed at normal rates in every category.

**Symptom: a hand-written client retry regenerates the answer from scratch.** Claude Opus 4.8 requests normally do not accept an assistant prefill, meaning partial assistant text that the model carries on from. A mid-stream block creates an exception. Next to the `fallback_credit_token`, `stop_details` contains `fallback_has_prefill_claim: true`, which permits the follow-up Opus 4.8 request to append the partial output as an assistant prefill and pick up where Fable 5 stopped.